`max_characters` is an optional field of the `text_editor_20250728` tool in the Claude Messages API. It caps how many characters are displayed when a file is viewed. The value is a number of at least 1, or null, and leaving it unspecified displays the full file. The field lists of `text_editor_20250124` and `text_editor_20250429` do not include it.

```json
{
  "type": "text_editor_20250728",
  "name": "str_replace_based_edit_tool",
  "max_characters": 10000
}
```